# Prompt caching in the Anthropic Ruby SDK

Prompt caching on the Claude API stores a stable part of a request, such as a long system prompt, so that later requests can read it from the cache. In the Anthropic Ruby SDK, the system prompt goes into `client.messages.create` under the keyword `system_:`. The trailing underscore is deliberate: it keeps the name from shadowing Ruby's built-in `Kernel#system`. The value is an array of text blocks, and plain Ruby hashes are accepted as blocks through the SDK's `OrHash` type alias.

To cache the system prompt, attach `cache_control` to the final block in that array:

```ruby
message = client.messages.create(
  model: :"claude-opus-5-6",
  max_tokens: 16000,
  system_: [
    { type: "text", text: long_system_prompt, cache_control: { type: "ephemeral" } }
  ],
  messages: [{ role: "user", content: "Summarize the key points" }]
)
```

An entry's time to live (TTL) can be set to one hour by adding a `ttl` key, so the marker becomes `cache_control: { type: "ephemeral", ttl: "1h" }`.

Placing the marker by hand is one of two options. `messages.create` also takes `cache_control:` as a top-level argument, and the marker then lands automatically on the last cacheable block of the request.

Whichever placement is chosen, the response shows whether caching took effect. Two counters on the usage object carry the evidence: `message.usage.cache_creation_input_tokens` and `message.usage.cache_read_input_tokens`. Printing both after each call is the way to confirm cache hits.